**SigV4 signing for Update Deployment on Claude Platform on AWS**

AWS SigV4 is the request-signing method that authenticates a call to the beta Managed Agents Update Deployment endpoint (`POST /v1/deployments/{deployment_id}`) on Claude Platform on AWS. It takes the place of the Anthropic API key bearer token that the direct Claude API example sends. In curl, two options work together:

```bash
--aws-sigv4 "aws:amz:$AWS_REGION:aws-external-anthropic" \
--user "$AWS_ACCESS_KEY_ID:$AWS_SECRET_ACCESS_KEY"
```

The `--aws-sigv4` value names the region and ends in `aws-external-anthropic`. The `--user` value joins the AWS access key ID and the secret access key with a colon.